**If Claude is replying, doesn't that prove my whole setup is running?**

*Chat works in self-hosted Claude Managed Agents, but once I ask the agent to run a shell command, nothing more happens.*

Replies don't prove that. Tools such as `bash` are run by a worker, a process that polls the session's environment. With no worker polling, Claude still replies, and the session then waits at the first call that needs a worker. No error appears while it waits.

Check that a worker is polling the environment this session uses. You don't have to abandon the session, because it continues as soon as a worker runs the pending call.

There's a second cause to rule out: a session also stalls when its memory stores fail to mount.